**Q: I always swap cert files with `mv`. Did that on our Docker Compose MCP tunnel for Claude Enterprise and the proxy never picked up the renewed cert. Why?**

The MCP tunnel proxy doesn't see a file that `mv` or `install` replaced. On Docker Compose, copy the new files over the old ones with `cp`, running from the install's deployment directory:

```bash
sudo cp /path/to/tls.key data/tls.key && sudo cp /path/to/tls.crt data/tls.crt
```

Replace `/path/to` with the directory that holds your new server certificate and key.

Since you already used `mv`, read the `mcp-proxy` log. If it shows no reload and no failure, create both containers again. They start with the new files.